# Code Review: Plugin Maintenance Script, Anthropic Go SDK

The submitted Go code uses the Anthropic Go SDK to download a plugin version, remove an installation setting, delete the plugin and validate a marketplace repository.

```go
var v *anthropic.PluginVersion
v, err = client.Organization.Plugins.Versions.Download(ctx, version, dlParams)                   // A
removed, err := client.Organization.Plugins.InstallationSettings.Remove(ctx, pluginID, rmBody)   // B
gone, err := client.Organization.Plugins.Delete(ctx, pluginID, delBody)                          // C
report, err := client.Organization.PluginMarketplaces.ValidateRepository(ctx, marketplaceID, vb) // D
```

**A.** The version is the correct positional string, but the result type is wrong. `Download` fetches GET /v1/organizations/plugins/{plugin_id}/versions/{version}/content and gives back a plain `*http.Response`, not an SDK struct. Keep `dlParams` as `anthropic.OrganizationPluginVersionDownloadParams`.

**B.** This line compiles and is still a bug. `Remove` wants the target, which fills the end of /v1/organizations/plugins/{plugin_id}/installation_settings/{target}. It sends DELETE with `anthropic.OrganizationPluginInstallationSettingRemoveParams` and returns `*anthropic.DeletedPluginInstallationSetting`. The same rule applies to `Update`, which posts `anthropic.OrganizationPluginInstallationSettingUpdateParams` to that path and returns `*anthropic.PluginInstallationSetting`.

**C.** Drop the third argument. `Delete` accepts only the context and plugin ID, sends DELETE /v1/organizations/plugins/{plugin_id}, and returns `*anthropic.DeletedPlugin`.

**D.** Validation has no marketplace ID parameter. `ValidateRepository` takes only `anthropic.OrganizationPluginMarketplaceValidateRepositoryParams` for POST /v1/organizations/plugin_marketplaces/validate_repository. Its sibling `ValidateArchive` takes only `anthropic.OrganizationPluginMarketplaceValidateArchiveParams` for POST /v1/organizations/plugin_marketplaces/validate_archive. Each returns `*anthropic.PluginMarketplaceValidationReport`.

Revised calls:

```go
resp, err := client.Organization.Plugins.Versions.Download(ctx, version, dlParams)
removed, err := client.Organization.Plugins.InstallationSettings.Remove(ctx, target, rmBody)
gone, err := client.Organization.Plugins.Delete(ctx, pluginID)
report, err := client.Organization.PluginMarketplaces.ValidateRepository(ctx, vb)
```